A developer adding custom Zoom video sessions to a Next.js, Vue or Nuxt app can find integration patterns in `web/examples/framework-integrations.md`, while one who wants the official React hooks library can turn to `web/examples/react-hooks.md`. Both files are examples in the web guide of the Zoom plugin's Video SDK skill, `build-zoom-video-sdk-app`, from the anthropics/knowledge-work-plugins repository. That guide documents the JavaScript/TypeScript SDK, which the skill calls the Web Video SDK.